**Field guide: upgrade signals where the value decides, in `anthropic` Python SDK 1.x**

Some search terms for the 0.x to 1.x upgrade of the `anthropic` Python SDK match both harmless and affected code. For these, the matching line has to be read.

| Search term | Affected when | Not the target |
|---|---|---|
| `output_format` | the value is a raw dict, `output_format={...}` | the helper argument `output_format=Model`, which is unchanged |
| `body=` | a `client.get`, `post`, `put`, `patch` or `delete` call passes bytes | a value that is not `bytes` |
| `.parse(` | the call is `messages.parse(stream=...)` | `urllib.parse` and similar names |
| `isinstance(` | a check against `Stream` or `AsyncStream` is aimed at a message stream | checks against other types |
| `temperature`, `top_p`, `top_k` | the value feeds an Anthropic SDK call | a thermostat variable |

Bytes reach `body=` in three ways: as a `b"..."` literal, as the result of `.encode()`, or through a variable that holds bytes. The third form gives no hint on the line itself, so trace the variable.

The three sampling parameters were removed in 1.x, and they can sit far from the call. A dict such as `{"top_p": 0.9}` that is later passed into an SDK request counts, which is why the search covers quoted keys as well as keyword arguments.

Header maps need similar reading. Wherever `default_headers`, `extra_headers` or `ANTHROPIC_CUSTOM_HEADERS` is set, look for one header name written in two casings and for values of type `bytes`.

One related term is specific enough to find directly: `compaction_control` marks client-side compaction in the tool runner, and each use should be checked.